Recruiters at a staffing firm get material to Claude in many ways: files from Microsoft Teams, email attachments, meeting content. Their manager asks the developer whether the new upload-screening server sees all of it.

It can't be counted on to. The server receives file checks, which are in beta for Claude Enterprise organizations (some can't use them) and concern files that members upload on claude.ai. Content arriving by another route isn't checked, or isn't always checked. That includes files from Slack, Microsoft Teams, Discord or email, as well as meeting content. It includes text synced from a connected source such as Google Drive. It also includes files that Claude fetches or sends through a connector, or moves from a linked computer.

One connector case is covered: a file that the member attaches from a connector and that is stored as a file, such as an image.